**`scope_id` ties a file listing to a Claude Managed Agents session**

`scope_id` is the `files.list` parameter that points the listing at one session, meaning one run of an agent in Claude Managed Agents. Its value is the session's ID:

```
files.list({scope_id: session.id, ...})
```

Here `session` is the created session, and `...` stands for any other arguments to the call. The files found this way are the session's artifacts, which land in the directory `/mnt/session/outputs/`.